# Troubleshooting guide: a Zoom local recording is cut short or hard to find

This guide covers local recording with the Zoom Meeting SDK on Windows, where a meeting is saved to the local disk as MP4. The checks come from the local-recording guide in the partner-built Zoom plugin in Anthropic's knowledge-work-plugins repository.

**The recording ended before the app stopped it.** Check disk space. Recording will stop when the disk is full, and the plugin's advice is to monitor for the `Recording_DiskFull` status.

**It is unclear what state the recording is in.** Local recording status changes arrive in the `onRecordingStatus` callback as one of five `RecordingStatus` values:

```cpp
enum RecordingStatus {
    Recording_Start,       // Recording started
    Recording_Stop,        // Recording stopped
    Recording_DiskFull,    // Disk full error
    Recording_Pause,       // Recording paused
    Recording_Connecting   // Connecting to recording service
};
```

A paused recording, a stopped one and one still connecting to the recording service each have a distinct value, and so does the disk full error.

**The app is not getting the MP4 completion callback.** `onRecording2MP4Done()` signals that conversion to MP4 has completed, and it has a precondition. The app must call `EnableLocalRecordingConvertProgressBarDialog(false)`, and the call has to come before the meeting starts.

**The file cannot be found.** Look in the user's Zoom recordings folder, whose default location is `%USERPROFILE%\Documents\Zoom\`. Recordings are placed in a meeting subfolder named in the form `Meeting ID - Date/`. That location is only the default; the exact path is provided in `onRecording2MP4Done()`.